**OpenTelemetry help and live-docs checks in Claude Code**

Managing OpenTelemetry destinations became possible with service account keys and with Workload Identity Federation tokens, and a Claude Code skill was updated to say so in version 2.1.309. A request to add OpenTelemetry now brings an offer of both SDK tracing and API tracing. Before calling a feature unsupported, the skill consults the live docs. The skill is `/claude-api`.